An organization that makes pharmacy software processes protected health information (PHI) and holds a Business Associate Agreement (BAA) with Anthropic. One of its developers wants zero retention on Claude's most capable models and expects that an admin accepting the terms will switch it on.

The offering he has in mind is Enterprise Frontier Safeguards (EFS), which is in beta. On Claude Platform, accepting the terms grants EFS access only to organizations that don't process PHI. Holding a BAA with Anthropic leaves that condition unchanged, so acceptance won't open EFS for this organization.

Switching clouds is no way around it. For an organization with a BAA, EFS is not currently available on Claude Models on Google Cloud (Google managed), and it is not currently available on Amazon Bedrock either. His plan shouldn't count on EFS from those two platforms.